**Getting a repository mounted at `/workspace/repo` (Managed Agents, Ruby SDK)**

An agent that should work on `https://github.com/org/repo` gets the repository through its session. Claude Managed Agents (beta) treats a mounted repository as a session resource, which is an item listed under `resources` when the session is created. Supply the address, the path to mount at and a GitHub token, then mark the item with the type `"github_repository"`.

```ruby
repo = {
  type: "github_repository",
  url: "https://github.com/org/repo",
  mount_path: "/workspace/repo",
  authorization_token: "ghp_your_github_token"
}

session = client.beta.sessions.create(
  agent: agent.id,
  environment_id: environment.id,
  async_tools: {type: "enabled"},
  vault_ids: [vault.id],
  resources: [repo]
)
```